# Worked example: reading size errors through a day in Claude Code

Priya spends a day debugging a layout with Claude Code and meets several request errors. Each one describes a different limit.

In the morning she attaches a screenshot and gets `Image was too large`. With another picture she sees `API Error: an image in the conversation could not be processed and was removed`, so she knows that this image has been taken out of the conversation.

Later she sees `Request too large for the API's 32MB request limit`. The limit here is measured in megabytes: the Claude API accepts requests of up to 32MB. A shorter wording, `Request too large`, also reports an oversized request.

By afternoon the conversation is long, and she runs:

```text
/context
```

The output includes a line of the form `Context exceeds the ...-token limit by ... tokens`. This limit is counted in tokens, unlike the 32MB one. Claude Code also shows `Context limit reached · /compact or /clear to continue`, and Priya picks `/compact`, one of the two commands offered. Had the message been `Context limit reached · /clear to continue`, `/clear` would have been the only command named.

Her last session consists of one enormous exchange. Compaction, the operation that `/compact` runs, is unavailable for it, because Claude Code cannot compact a conversation made of a single exchange. Either `A single-exchange conversation cannot be compacted` or `Prompt is too long · this conversation is a single exchange` signals this case.